**Avoiding a hand-written agentic loop for Claude**

An agent that uses tools through the Claude API repeats a fixed sequence. It sends a request, inspects `stop_reason` to see whether Claude wants a tool, executes the requested tools, adds their results to the conversation, and starts over. A developer who prefers not to write that cycle can hand it to the SDK, supplying tools as a list of functions and collecting the last message after the loop ends. The SDK feature that does this is the tool runner, found under beta messages, for example `client.beta.messages.tool_runner()` in Python.